**Auto mode and Bash commands in Claude Code Action**

Auto mode is the default in Claude Code Action (`anthropics/claude-code-action`). In this mode, a safety review decides any Bash command that no allow rule covers, and the review can block the command. Other permission modes treat Bash differently: with `--permission-mode acceptEdits` or `default`, most Bash commands are denied unless they have been allowed. Either case can explain why a requested Bash command was not executed.